**Q: What kinds of jobs are actually worth making into Claude Code subagents? Concrete examples, please.**

Anthropic's AI-native SDLC playbook, dated August 21, 2026, offers three examples of repeated jobs that suit a subagent, meaning a scoped helper that runs inside one session with its own context window and tool limits.

- A code simplifier strips needless complexity after the main agent finishes.
- A verifier runs the app and checks its behavior.
- A researcher explores the codebase and reports back without flooding the main context.

What these share is that they recur across many tasks, which is the kind of job the playbook says subagents fit. Each would be written as a markdown file in `.claude/agents/` with a name, a description of when to use it, and its permitted tools.